Evidence suggesting a causal relationship with the drug is the condition for a sponsor to report an adverse event as a suspected adverse reaction; without it, the event is not reported under that label. Any suspected adverse reaction that is serious and also unexpected has to be reported by the sponsor. The FDA clinical protocol template in Anthropic's clinical-trial-protocol skill takes both rules from 21 CFR 312.32(c)(1).